**Before and after: narrowing a refund tool's input to an ID**

In a Claude API agent that uses async tools, results can arrive long after their calls, and planted text can pose as a result in the interval. The input that a risky tool accepts determines how much such text can affect.

**Before.** This Python signature lets the conversation supply everything:

```python
def issue_refund(payee: str, amount: str, approved: bool) -> dict[str, str]:
    ...
```

Both `payee` and `amount` come straight from Claude's call, so injected text could influence them. The `approved` flag reports only what Claude believes.

**After.** The tool accepts one value, the refund's ID:

```python
approved_refunds: set[str] = set()  # Filled only by your approval system.


def issue_refund(refund_id: str) -> dict[str, str]:
    if refund_id not in approved_refunds:
        return {
            "status": "failed",
            "content": f"Refund {refund_id} has no approval on record. Nothing was paid.",
        }
    # Pay once. Read the amount and the payee from your own record of the refund.
    return {"status": "completed", "content": f"Refund {refund_id} is paid."}
```

**What moved.** Approval now comes from `approved_refunds`, which the approval system fills directly. Neither Claude's arguments nor text that a tool passes on can write to it, and the call is refused until the ID is present. The amount and payee come from the application's stored refund.

**Other tools.** Addresses and URLs get the same treatment as payees: look them up by ID. The alternative is to accept the value and check it against a list that the application keeps.

**Returning the outcome.** The agent loop copies `status` and `content` into the `tool_result` block for the call, so Claude learns whether the refund was paid or refused.